A researcher finishes a simulation through a Model Context Protocol (MCP) server on Friday and checks on it Monday. The server says the job was not found, and she suspects a bug because the ID is correct. Under SEP-1686 (Tasks, created 2025-10-20), this is compliant. A receiver, the side that runs a task, has no obligation to keep task metadata indefinitely. An expired task may produce this JSON-RPC error:

```json
{
  "jsonrpc": "2.0",
  "id": 71,
  "error": {
    "code": -32602,
    "message": "Failed to retrieve task: Task has expired"
  }
}
```

If the receiver has already purged the expired task, it may instead return `-32602` with "Failed to retrieve task: Task not found". Her client should therefore treat "not found" as a possible sign of expiry. SEP-1686 preserves the experimental design from the `2025-11-25` specification.